**I assumed Claude would write a separate chat recap and then go through the tables after a /pre-meeting run. Is that how it works?**

No. The /pre-meeting skill in Anthropic's Claude for Financial Advisors plugin follows what it calls the "Summary-First Convention". Claude is told to open its chat reply with the Executive Summary from the prep file itself, the same text, and not to draft a second version for chat. Then the summary portion stops. The tables remain in the file, and Claude doesn't walk the advisor through material they can read for themselves.